**Using your own Google Cloud key with Claude**

An organization that wants to supply its own Google Cloud key for Claude Platform, Claude Enterprise, or Claude Models on Google Cloud (Anthropic managed) starts by making the key in Google Cloud KMS. It then grants Anthropic access and brings the key into use in the chosen product. An administrator who would like Claude Code to handle the configuration can enter the following:

```text
/claude-api help me configure a customer-managed encryption key with Google Cloud KMS
```

The feature being configured is called customer-managed encryption keys, abbreviated CMEK.